Video frames from the Zoom Video SDK must be marshalled to the UI thread before a Windows app displays them, and the calls depend on the framework. In WPF the handler tests thread access and, if the test fails, queues itself again:

```csharp
if (!Dispatcher.CheckAccess()) {
    Dispatcher.BeginInvoke(new Action<object, VideoFrameEventArgs>(OnPreviewVideoReceived), sender, e);
    return;
}
```

WinForms does the same job with `InvokeRequired` plus `BeginInvoke`. Both pairings come from the Video SDK Windows UI Integration Guide of the Zoom plugin in Anthropic's knowledge-work-plugins GitHub repository.